**Help desk script: "I can't create an Admin API key"**

Use this script when a caller wants to pull Claude usage or cost history through the legacy Usage and Cost API and finds no way to get an Admin API key. The caller is right to look for one: the endpoints `/v1/organizations/usage_report/messages` and `/v1/organizations/cost_report` sit inside the Admin API and accept only Admin API credentials.

**Ask:** "What kind of account are you signed in to?"

*"My own Claude Console account, just me."* Explain that an individual Console account can't create an Admin API key. The first step is to set up an organization. Send the caller to the Organization settings page in the Claude Console, `platform.claude.com/settings/organization`.

*"Our company's claude.ai Team plan."* Explain that organizations on the Team plan don't have the Admin API, so they don't have the Usage and Cost API either. Follow up with the next question.

**Ask:** "Does your company also have a Claude Console organization?"

*"Yes."* The Admin API can be used with that organization.

**Once the caller has a Console organization,** list the credentials that the endpoints accept:

- a Console Admin API key, which begins with `sk-ant-admin01-...`
- an access token that has the `org:admin` scope
- a personal or service account key scoped to the organization

**Before closing the ticket,** ask whether this is a new integration. If it is, recommend the Usage and Cost Analytics API, which is in beta and takes the same Admin API credentials for Console organizations.